Two engineers share work on an inventory-forecasting agent that runs on Claude Managed Agents. One of them follows the agent's sessions live from his terminal every day. The other installed the ant CLI long ago, has not updated it since, and wants to join in on the same kind of live view.

Her first step is making sure her CLI is recent enough. The command that attaches a terminal to an existing Managed Agents session, `ant beta:sessions connect`, requires version 1.32.0 or later of the ant CLI. If her installation is older than 1.32.0, she updates it. With a qualifying version installed and authenticated, she can attach to a session in her workspace by its ID and follow its transcript:

```bash
ant beta:sessions connect sesn_011CZkZAtmR3yMPDzynEDxu7
```